The maker of a crossword-clue generator plans to host everything in the Azure location closest to his office, and he dreads filling in yet another resource creation form.

Two points about Claude in Microsoft Foundry change his plan. First, distance from the office isn't the deciding factor. A Foundry resource, the container for security and billing configuration that holds Claude deployments, must be in an Azure region where the intended Claude model is available. He should settle on the model, check Microsoft's regional availability for it, and then choose the region.

Second, he has a choice of routes in the Foundry portal (`https://ai.azure.com/`). He can follow Microsoft's instructions to create the resource directly, or he can create a Foundry project, which creates a resource for him. Either way, he notes the resource name for use in API endpoints.